**Worked example: chasing invoices with only a CSV**

An owner has installed Anthropic's Small Business plugin but has connected no accounting, payment or mail tools. She wants reminders for customers who owe her money. The plugin's invoice-chase skill covers this case: with no connector at all, it takes an accounts-receivable (AR) CSV, a file listing what customers owe, and returns drafted reminders.

**Step 1: the input.** The owner uploads her AR CSV. That file is the AR report for the run.

**Step 2: the recipient list.** Suppose she mentioned in an earlier conversation that a certain customer was behind on payment, but that customer is absent from the CSV. The skill tells Claude not to draft a reminder for anyone who does not appear in an AR report and never to pick recipients from memory. Under that instruction, the remembered customer gets no draft.

**Step 3: the voice.** Before writing, Claude is instructed to read the plugin's shared voice profile, which governs how a message sounds. The skill's reason is that reminders go out under the owner's name.

**Step 4: the firmness.** Each customer's payment history sets the tone. A good payer on the list is due a gentle reminder, while a repeat-late payer is due a firm one.

**Step 5: the output.** With no mail connector, the skill's route is draft only, so the reminders come back as copy formatted to paste. Had Gmail or Microsoft 365 been connected, they would have been queued as real drafts in the owner's mailbox.